# Memo to a platform team: where Claude Desktop v4.23118.0 touches your servers

Claude Desktop v4.23118.0 shipped on 2026-11-05. In third-party (3P) deployments, four of its changes involve systems that a platform team runs.

Start with the SSH hosts. The beta key `sshConfigs` was added so that an organization can offer SSH connections to everyone in Code's environment menu. `sshHostAllowlist` remains the check on every connection, those from `sshConfigs` included.

The hosts may also need a launcher. `claudeCodeProcessWrapperEnabled`, new in this release, makes Code sessions start through the `processWrapper` launcher named in Claude Code's managed settings, whether on the device or on the SSH host. Supplying the inference credential is the launcher's job. Three kinds of session skip the launcher: those that run on Windows, those in WSL and those in Cowork.

Code review servers are affected next. `disableNonessentialServices` was extended so that the Code tab also stops reading the status of GitLab merge requests and Gerrit changes. Teams on GitHub see no difference from this change.

The last system is the Claude apps gateway. Its spend admins got an "Apps gateway admin" item in the user menu, where they can set spend limits and pooled budgets and see spend. Two exports are available there: spend by group, and the log of spend limit changes. If the item is absent, check its two conditions, which are that people use the gateway's own sign-in and that `bootstrapUrl` is on the gateway's address.